`setup_listener.sh` is the setup script that installs the dependencies of the Accounting Email Listener, the Python Gmail labeler in the email-agent demo of anthropics/claude-agent-sdk-demos. It has to be made executable before it is run:

```bash
chmod +x setup_listener.sh
./setup_listener.sh
```

A manual alternative creates a virtual environment (an isolated Python package folder), activates it, and installs the packages with pip:

```bash
python3 -m venv venv
source venv/bin/activate
pip install -r requirements.txt
```